**Reading `audit+easy` and similar labels**

A name like `audit+easy` in a Claude Code permission notice means the engine ran those plugins as a single batch, so they are listed jointly. The same notice labels what held over them. If it says `in your settings` and gives a rule, the kind is `deny rule` or `ask rule`. Otherwise it is `<event> hook's ask`, `<key> setting's ask`, `<plugin>'s ask`, `ask cap`, `permission prompt` for an ask naming nothing, or `refusal` for a deny naming no rule. These labels belong to the held-verdict notice of sec-default, the mod that guards an organization's policy.